Sorting crypto transactions for the books involves several tasks: picking an account from the chart of accounts for a transaction, handling recurring patterns, and grouping trades and internal transfers. Claude can carry out all three when it is connected to the crypto accounting software Breezing. For recurring patterns, the Breezing connector lets Claude both create rules and apply them, and the accounts that it assigns come from the user's chart.